**Which systems does Anthropic's vendor-check skill look in, and does the order matter?**

There is a set priority order. The vendor-check skill in Anthropic's Legal Productivity Plugin starts with the CLM, short for Contract Lifecycle Management. The CRM comes second and email third. Document storage is fourth, with Box, Egnyte and SharePoint given as examples, and chat is last, with Slack and Teams as examples. Every one of the five carries the same condition: it is searched only if it is connected. A team with email and document storage connected but no CLM would therefore get a search of just those available systems, and the skill tells Claude to state which sources were checked and which were not.